**How can the Claude API tell that I changed history? I'm not flagging edits anywhere.**

You don't need to flag anything, because the request itself is the evidence. On preserved-thinking models such as Claude Fable 5.2 or Opus 5.5, each `thinking` block has a `signature` recording the conversation behind it: the top-level `system` prompt, the set of `tools`, and the earlier messages. When the transcript comes back, the API recomputes that record from the request as you sent it and requires a match with the `signature`.

A second test, the model check, is separate. It decides whether the model you are calling now can read the block at all, which matters when a conversation switches models.